Converting gene IDs is the fix for a scANVI label transfer in which the genes of the annotated reference dataset and the unannotated query dataset don't match. The underlying cause is that the two datasets name their genes differently. This advice appears in Anthropic's bio-research plugin, where the scvi-tools skill's label transfer reference, `label_transfer.md`, records the problem in its troubleshooting table as "Gene mismatch".